Sending a request to the Claude API from Ruby starts with a client object that has an API key. Once that object exists, methods such as `messages.create` are called on it. In the Anthropic SDK for Ruby (the `anthropic` gem), the call that builds this object is `Anthropic::Client.new`. Passing `api_key` as shown below is optional, because that environment variable is the default.

```ruby
anthropic = Anthropic::Client.new(api_key: ENV["ANTHROPIC_API_KEY"])
```